A long prompt can fail to reach an organization's custom OpenTelemetry collector if the user closes the task pane of Claude for Excel, PowerPoint, Word, or Outlook mid-turn and the attribute size cap has been raised. At close, the Claude for M365 add-in tries to send the turn's open spans, but a span or log record that exceeds the remaining room is left unsent. The cause is a browser restriction: all requests sent while a task pane closes share a total of 64 KB.